**Q: New org owner here. How do I turn on the Analytics API in Claude for Government? Is an admin key all I need?**

A key isn't enough, because the Analytics API, which returns your organization's token usage and estimated cost, is off by default. There are two steps:

1. In the organization admin portal, go to **Settings > Config**, expand **Analytics API** under **Admin Console**, turn on its switch, and click **Save changes**.
2. Create an admin API key with **Usage and cost reports** selected.

If **Analytics API** is marked **Locked by your tenant**, you can't change the setting from your organization. Only a tenant administrator can change it, so you would have to ask one. The API is currently in beta.